A consultant planning a day of work worries that one confusing state website, or one that demands an account, could stall the whole effort to collect Medicaid manual links. The state policy crawl in the fraud-detection skill of Anthropic's healthcare plugin (anthropics/healthcare) has three limits in `state-policy/CRAWL.md` that address this. First, Claude does not download PDFs in the loop; that is the job of `fetch-reference.js` once the configs exist. Second, it does not try states that require login or registration for their manuals, and instead notes "login-gated" and moves on. Third, it spends no more than 5 minutes per state. If a site is a maze, it captures the index URL plus a note and moves on.